**`_state.json.harness_paths`**

`harness_paths` is a field in `_state.json`, the saved state of the `/claude-api hillclimb` workflow, which improves a Claude app over repeated runs of a fixed eval. It holds repo-relative paths to the eval harness: the runner script, the grader and any file that the eval command executes. The user names these files during setup. If any of them has changed since the user last ran the runner with `--approve-harness`, the eval runner refuses to start.